# Runbook: is the project gone? After a Claude Compliance API delete

Use this entry when `DELETE /v1/compliance/apps/projects/{project_id}` was sent for a project in the new projects experience and the outcome is unclear. It also applies to `DELETE /v1/compliance/apps/chats/files/{claude_file_id}` on one of that project's files.

**Step 1. On a 403, read `error.details.error_code`.**

- `organization_requires_own_api_key`: Nothing was deleted. The project's organization lets only a key created in that organization delete this kind of project. Send the call again with a Compliance Access Key that covers that organization alone.
- `organization_compliance_restricted`: Stop, and do not retry. Among the organizations that your key reaches, one disallows deleting this kind of project through the Compliance API. The same response can follow an earlier call that already deleted the project, so it does not tell you whether the project exists. If the content has to be deleted, contact your Anthropic representative.

**Step 2. On a 404, recall the general rule.** When the message names a resource or resource type, the ID in the path does not exist or was deleted earlier. Compliance API deletes are permanent, so an ID that once worked and now returns 404 usually points to content that is gone. A delete call or a retention policy removed it. For a file or artifact, a user may have deleted its chat in claude.ai.

**Step 3. Apply the exception before closing the ticket.** The general rule is weaker in the new projects experience:

- A file ID recorded before the file was last saved usually returns 404 even though the file is still there.
- The API does not return every project of this kind, so a 404 leaves open that the project or its files still exist.

Record these cases as unconfirmed.